**Q: Rank these by cost for me: Mythos 5, Fable 5.2, Opus 5.6, Sonnet 5.6, Haiku 5.5.**

From most to least expensive, by base price per million tokens (input / output):

1. Claude Mythos 5: $10 / $50
2. Claude Fable 5.2: $8 / $40
3. Claude Opus 5.6: $4 / $20
4. Claude Sonnet 5.6: $2 / $10
5. Claude Haiku 5.5: from $0.10 / $0.50

The Haiku 5.5 figure is a "from" price. Size limits don't follow the ranking: each of the five has a 1M-token context window and a 128K-token max output on the synchronous Messages API. Claude Mythos 5 costs five times what Claude Sonnet 5.6 does on both input and output, and it is restricted to organizations verified through Anthropic's verification programs.